A generic setup checklist at a travel-itinerary planner for tour agencies includes "fetch an Anthropic portal URL for every agency". The step returns `404` for all of them, and the developer wonders whether launch is blocked.

The step calls `POST /v1/user_profiles/{id}/action_urls` on the Claude API, which creates a Verification Portal enrollment link for an end customer's user profile. A `404` has two possible causes: the user profile ID can't be found, or creating enrollment links isn't enabled for the planner's organization. The status is identical, so the developer should confirm the IDs first.

Launch need not wait. Enrollment links exist so that a customer can use an Anthropic program, such as the Cyber Verification Program, through a platform. They can be skipped when no end customer needs a program that way, and also when link creation isn't enabled for the organization.